**Manual cache control in the Claude API**

Manual cache control is the form of Claude prompt caching in which `cache_control` is attached to specific content blocks rather than to the request as a whole. It is the choice when fine-grained control is needed. The alternative, automatic caching, uses a top-level `cache_control` and caches the last cacheable block. A manually marked text block, as a Python dictionary:

```python
{
    "type": "text",
    "text": "You are an expert on this large document...",
    "cache_control": {"type": "ephemeral"}
}
```